# Four questions for your platform administrator before Claude Fable 5.2

Some migration work depends on how the organization is set up rather than on application code. A developer leaving Claude Opus 5.5 should get these answers first.

**Is the organization or workspace under Legacy ZDR?** Legacy ZDR is a legacy zero data retention arrangement. Claude Fable 5.2 needs 30-day data retention and isn't available under Legacy ZDR unless Anthropic expressly authorizes it. Without a change, each Claude API request to the model fails with a 400 `invalid_request_error`. Either enable 30-day retention for a workspace or contact the Anthropic account team.

**Does the organization use customer-managed encryption keys (CMEK)?** If so, structured outputs are supported on Claude Opus 5.5 but not on Claude Fable 5.2. Take `strict: true` and `output_config.format` out of migrated requests and validate the output in your own code. Where structured outputs remain available, check schema complexity: Claude Fable 5.2 allows 20 strict tools where Claude Opus 5.6 allows 256, and a request over a limit gets a 400 error.

**Is fast mode traffic on the Claude API or Google Cloud?** Messages API requests to Claude Fable 5.2 use `speed: "fast"` on the Claude API, on Claude Models on Google Cloud (Anthropic managed) and on Claude Models on Google Cloud (Google managed). For the last of these, prices come from Google Cloud.

**Is any of it on Claude in Microsoft Foundry, and who hosts the deployment?** Fast mode for Claude Fable 5.2 is supported there for deployments hosted on Anthropic. It is selected by model ID, so requests target a `claude-fable-5-2-fast` deployment and contain no `speed` parameter.